**If I move my plugin's MCP server from Basic Auth to OAuth, does the config really shrink to just a type and a URL?**

It does. The plugin-dev toolkit's MCP authentication reference for Claude Code plugins starts from a Basic Auth header:

```json
{
  "headers": {
    "Authorization": "Basic ${BASE64_CREDENTIALS}"
  }
}
```

and replaces it with a configuration that has no credentials at all:

```json
{
  "type": "sse",
  "url": "https://mcp.example.com/sse"
}
```

This works because Claude Code handles the OAuth 2.0 flow automatically for SSE and HTTP servers. Four benefits of the move are listed: better security, no credential management, automatic token refresh and scoped permissions.